You type `ant models list --max-items 3` at a terminal, and an interactive screen appears with the cap having no effect. That is expected in the Anthropic CLI: without `--format`, list and retrieve commands at a terminal (also `stream`, in versions before 2.17.0) start an interactive interface that pays no attention to `--max-items`, `--transform` or `-r` on lists and streams. The interface is named `explore`. The fix for a list command is an explicit format:

```sh
ant models list --max-items 3 --format json
```